**I came across something called React Aria while looking through the Claude marketplace. What is it for?**

React Aria is a plugin listing in the Claude marketplace on claude.com, and its stated purpose is to "Build accessible UI components with React Aria." UI stands for user interface. What the plugin actually supplies is a set of tools for browsing the React Aria documentation. In other words, its contribution to building accessible components is access to the documentation for React Aria. The listing's page in the marketplace carries an "Add to Claude" link, which opens in a new tab.